`international-expansion` is a reference skill that holds the detailed tracker schema, the item-status rules and the dependency logic for expansion trackers in the employment-legal plugin of Anthropic's claude-for-legal repository. These trackers are files recording the items of a country's international expansion project. The plugin's `expansion-update` skill, which refreshes those trackers, points to this reference skill and says to load it before doing substantive work.